A subtitle-editing service asked Anthropic to let new users register straight from Claude, and its status in the Claude Console now looks just as it did before the request. The developer is tempted to send everything in a second time.

She should hold off. For sign-up from your connector, part of the Signing in with Claude beta, the **Sign-up with Claude** column shows **Test link only** whenever the **Continue with Claude** dialog box is limited to the connector's test page on claude.ai. That description also fits a connector that Anthropic has approved, because the status stays the same until Anthropic turns the dialog box on. The column alone can't settle which case applies to the subtitle service. An approved connector shouldn't be submitted again, so the right move is to contact Anthropic support and ask whether this one was approved.